**We have our own HTTP layer in our Go services. Am I stuck with the Anthropic SDK's built-in HTTP client, or can I hook into it?**

You aren't stuck with it. The Anthropic Go SDK gives you two options for HTTP customization. `option.WithMiddleware` adds request middleware, and `option.WithHTTPClient` swaps the default `http.Client` for one that you provide.

```go
client := anthropic.NewClient(
	option.WithHTTPClient(&http.Client{}),
)
```

One concrete reason to replace the client is long waits. The SDK's default HTTP client waits at most 10 minutes for response headers, even when you set a timeout with `option.WithRequestTimeout()`. To wait longer than that, also supply your own client, such as `&http.Client{}`, through `option.WithHTTPClient`.